# Troubleshooting: a Claude plugin behaves differently in chat and in Claude Code

**Symptom.** You added a plugin in claude.ai. Its agent runs when you use Claude Code on your computer, but nothing equivalent happens in a chat conversation.

**Background.** A plugin is a bundle of skills, MCP connectors, and commands and agents that you add to Claude as one unit. It is saved to your Claude account, so it becomes available in Cowork and Claude Code without a second installation.

**Likely cause.** Being available on a platform doesn't mean that every component of the plugin works there. Each kind of component has its own support status in chat, Cowork, the Claude desktop app, and Claude Code. Chat skips agents and hooks, with one exception: a conversation in the unified Claude experience, which combines chat and Cowork.

**What to do.**

1. List the components the plugin contains, such as skills, connectors, commands, agents, and hooks.
2. Look up each one's support on the platform where you want to use it.
3. Move the work to a platform that supports the component you need. Agents and hooks can run commands on your computer in Claude Code running there and in Cowork sessions on your computer.
4. Open your plugins list at claude.ai/customize/plugins/yours and confirm the plugin is turned on.

**Related question: can I handle this plugin from the terminal?** Yes. Claude Code supports installing and managing plugins from its command line, and that covers plugins synced from your account as well as ones you install there. A plugin you first added in claude.ai or the desktop app is therefore one you can manage from Claude Code.